**Q: I've been eyeing the Bing Webmaster Tools by Markifact plugin for Claude, but I'm nervous. My understanding is that once it's connected, it blocks URLs and submits sitemaps on its own without checking with me. Is that how it works?**

A: No. The plugin's listing in the Claude marketplace states, "Every change waits for your approval." The listing attributes the work to what it calls Markifact's Bing Webmaster Tools MCP, which can make three kinds of change in Bing Webmaster Tools. It submits URLs and sitemaps, it blocks and unblocks URLs, and it adds and verifies sites. By the listing's account, a URL block or a sitemap submission is held until you approve it, and the same applies to adding or verifying a site.